Before a travel booking company launches its itinerary-repair agent on its own cloud account, a network engineer asks the developer which components talk to which, and in what direction.

In self-hosted Claude Managed Agents, one deployment is made of one or more servers, their database, and your sandboxes (the isolated workspaces where tools run). The applications, the server, the database, and the workers all sit inside the company's network.

The main flows are as follows. Applications call the server over the Managed Agents API. Workers, the programs that run the agent's shell and file tools, poll the server for work. The server writes its data to the database. For each model call, the server contacts the inference provider that the company configures, which is the Claude API by default.